**Our network team wants a list of outside sources before they open egress for the first `docker compose up` of self-hosted Claude Managed Agents. What gets pulled?**

The first build of the Docker Compose stack pulls from three places:

1. Docker Hub
2. The Alpine package repositories
3. GitHub releases

Network access on first start is therefore a prerequisite, even though you already have the release archive on the machine. The build happens when you run this from the archive's `compose` directory:

```bash
docker compose up --build -d
```

That list covers the build only. Separately, the running self-hosted Claude Managed Agents server calls the Claude API for model calls, using the Claude API key in `.env`.